The head of developer productivity at an insurance company has approval to try a new AI coding tool with a small set of people first. She has to decide how many to invite, whom to pick and what to ask of them.

Anthropic's article "How to scale agentic coding across your engineering organization" recommends starting with "super users": a pilot group of 20-50 developers who already use AI-assisted tools. The group serves several purposes. It validates the technology against the organization's codebase, identifies useful workflows and develops the internal expertise that will help broader adoption.

The article advises giving these developers time to experiment with common use cases, since direct experience shows which customizations provide value and how well the tool integrates with existing systems. They should document both what works and what doesn't, so that opportunities and challenges surface before access expands.